The code came first at a food-bank charity: a volunteer wrote the donor thank-you generator over one evening, installed the SDK, and assumed that owning a Google Cloud project was enough to start calling Claude. The coordinator asks what paperwork and switches remain.

For Claude Models on Google Cloud (Anthropic managed), the Claude API that Anthropic operates behind a Google Cloud project, first-time setup has three parts:

- a subscription through Google Cloud Marketplace, which is also how the platform is billed;
- two services to enable;
- an Anthropic organization.

The third item is needed even though credentials, access control and billing all come from Google. Anthropic's documentation page for the platform gives the steps for each part. The volunteer's SDK installation is a separate matter: it should be the latest release, and the Google Cloud clients are in beta.